"AI Fluency for small businesses," a Claude Academy course, was created in partnership between Anthropic, PayPal, Prospect Butcher Company, and MAKS TIPM Rebuilders. Prospect Butcher Company is a Brooklyn butcher shop, and MAKS TIPM Rebuilders is an automotive power-module rebuilder; these two small businesses are featured throughout the course. The material is copyright 2026 Anthropic and is released under the CC BY-NC-SA 4.0 license.